**`user.define_outcome`**

`user.define_outcome` is an event in the Claude Managed Agents beta, used by the Outcomes feature. It hands the session two pieces of text with two different readers. The first is a description of the deliverable, read by the writer agent that produces the work. The second is a rubric, read by the grader, the separate agent that checks the work after each writer turn.